The storage period for a Security posture attestation in claude.ai applies to both of its parts: the fields (control, value, dates, attesting account) and the comment (the written answer). Anthropic holds them until someone clears the attestation, or until Anthropic deletes them together with the organization. An exception concerns errors. When an error occurs as someone clears or replaces an attestation, the comment might stay stored afterward.